**Q: Where in the Claude model lookup response do I find out which kinds of thinking a model supports? I tried `capabilities.thinking.adaptive` and there's nothing there.**

You are one level too shallow. In the example response of the Get a Model endpoint (`GET /v1/models/{model_id}` in the Claude Models API), `capabilities.thinking` holds an overall `supported` flag and a `types` object. The individual entries sit inside `types`: `adaptive`, `between_tools`, `disabled` and `enabled`, each with its own `supported` flag. The example for `claude-opus-5-5` shows:

```json
"thinking": {
  "supported": true,
  "types": {
    "adaptive": { "supported": true },
    "between_tools": { "supported": true },
    "disabled": { "supported": true },
    "enabled": { "supported": true }
  }
}
```

The path you want is `capabilities.thinking.types.adaptive.supported`.